**Keeping a shared type and its call sites consistent**

Suppose a type in `packages/shared/` needs updating, and code in `packages/api/` and `packages/web/` uses it. Every one of those call sites has to be changed along with the type. Work of this shape is a change that spans packages, and Claude Code users have a pair of techniques for consistency here. Hand Claude all of it, type and callers, within a single session. Also have Claude produce a plan in plan mode before any file is edited.